Asking Claude to flag when it is assuming rather than knowing is a habit of Rick Smith, who owns Broadcast Blinds. It reflects the idea that landed best with owners at Anthropic's small business workshops: handle Claude like a new hire at first, let trust build, and hand over more as it gains context. Lina Ochman tied this to her second lesson from the Claude SMB Tour, dated September 10, 2026, that owners give AI important work yet worry about accuracy.